Connecting a logged Claude API request to its usage rows, or to the keys scoped to its workspace, comes down to comparing IDs. For usage and cost, check the `workspace_id` field in rows from the Usage and Cost Analytics API. For keys, check the `scope` field of Developer API keys in the Admin API. The default workspace's ID shows up in both fields, so it needs no special handling. The value to compare is the one in the `anthropic-workspace-id` response header.